Yuki, a mobile developer, took a wrong turn in a Claude Code conversation and used `/rewind` to back up past her last three messages. She then ran `/tui fullscreen` to stop the flicker, and the relaunched session opened without those three messages. She wonders whether something went wrong.

Nothing did. Switching to fullscreen rendering, a research preview, relaunches Claude Code with the conversation as it appears on screen. After an earlier `/rewind` in the session, the relaunch begins from the rewound point, and not from the longer transcript saved on disk.

The same rule covers the extreme case. Had Yuki rewound to before her first message and then switched renderers, Claude Code would have relaunched with an empty conversation.